Technicians using an appliance-repair app photograph rating plates and upload service manuals. The developer converts all of it to plain text first, then pastes "GOAL: produce a parts list" above the result before handing it to the agent.

Claude Managed Agents (beta) has user events, which the client sends to a session, for both jobs. A `user.message` event can hold text, image, or document content. The plate photo can therefore go in as an image and the manual as a document, without the conversion step.

The goal has an event of its own. `user.define_outcome` defines an outcome, something for the agent to work toward, such as the finished parts list.

What the agent says back arrives as `agent.message`, which carries the response as content blocks. Those blocks are what the app shows the technician.